The `exitHandler` in the Zoom plugin's iOS JS bridge pattern, part of the virtual-agent skill in Anthropic's knowledge-work-plugins repository, is one of two handlers placed on `window.zoomCampaignSdk.native`. Its `handle` function takes no argument and posts a fixed string, `'close_web_vc'`, to the native message handler `zoomLiveSDKMessageHandler`.

```javascript
exitHandler: { handle: function() { window.webkit.messageHandlers.zoomLiveSDKMessageHandler.postMessage('close_web_vc'); } }
```